A QA tester at a retail help desk finds that whenever an agent clicks away to another tab in the team's Zoom Contact Center app, the unfinished reply is wiped. The developer explains that he clears everything when the view is hidden, since he figured a hidden app is a closed app.

The Zoom plugin's guide "Contact Center App Lifecycle and Context Switching," in Anthropic's knowledge-work-plugins repository, warns against both parts of that reasoning. It lists hard cleanup on tab switch instead of engagement end as a failure mode, and it lists assuming that visibility equals process lifetime as another. The app instance may remain alive while the visible context changes.

The fix follows the guide's pattern: keep drafts by `engagementId`, load the target engagement's state on a context switch, and finalize or clear an engagement's data when that engagement reaches its end state.